# Decision guide: GitHub credentials in a Claude Code cloud environment

A cloud environment is the configuration that Claude Code cloud sessions run in, including their environment variables. Cloud sessions are offered on Pro, Max, Ultra, and Team plans and to Enterprise seats that include Claude Code. The choice here is whether to set `GH_TOKEN` or `GITHUB_TOKEN` yourself.

**When Claude only needs everyday issue and pull request work, set nothing.** Built-in GitHub tools read issues, list pull requests, fetch diffs, and post comments with no setup. They authenticate through the GitHub proxy, using the GitHub authentication method you configured, and your token never enters the container.

**When Claude needs an operation those tools lack, you can still leave both unset.** The pre-installed `gh` CLI can call the REST API with `gh api`, and REST-based subcommands such as `gh workflow list` also work. If the proxy is handling authentication for the session, both variables contain the placeholder `proxy-injected`, and the proxy swaps in your real credentials on outbound GitHub requests. That is enough for `gh api` calls against attached repositories. Subcommands built on GraphQL, including `gh pr` and `gh issue`, are rejected by the proxy.

**When a script reads the token value itself, set one.** Such a script would otherwise receive the placeholder, which isn't a usable token. A token from the environment settings reaches the container unchanged, and both scripts and `gh` use it directly. The cost is exposure, because everyone who uses the environment can read it like any other variable. The proxy route keeps the credential out of both the environment configuration and the session VM.

In neither case is `gh auth login` required, since `gh` picks up `GH_TOKEN` automatically. Asking Claude to run `echo $GH_TOKEN` reveals which case a session is in.